**Q: We reorganize our memory paths now and then. My understanding is that if my Terraform config points at a memory by ID through `anthropic_beta_bedrock_memory`, the ID is still valid after the path changes. Is that right?**

Yes. A memory, the text document stored at a path inside a memory store, keeps the same ID when its path changes. The ID is what you pass to retrieve, update or delete a memory.

In the Anthropic Terraform provider's `anthropic_beta_bedrock_memory` data source, you supply it through the optional String argument `memory_id`, in the form `mem_...`. The data source also exposes the ID of the memory as the read-only attribute `id`.

```hcl
data "anthropic_beta_bedrock_memory" "notes" {
  memory_store_id = "memstore_..."
  memory_id       = "mem_..."
}
```